**Letting Claude run a team's own data processes**

A team may have data preparation and analysis processes built around its own data and its own business logic, and may want Claude to run them. CARTO describes a way to do this in its Claude marketplace listing. The team publishes the processes as tools, which Claude can then run through the CARTO MCP (Model Context Protocol) Server. What gets published in this arrangement is CARTO Workflows.